An editor who lays out research for a publishing desk needs to know how much material to expect before a post-results report lands in his queue. How many pages, how many exhibits, and which typeface?

If the report comes from the earnings-analysis skill in Anthropic's GitHub repository anthropics/financial-services, the dimensions are set in advance. The skill, which belongs to the earnings-reviewer agent plugin, specifies an earnings update (a report on one quarter's results for a company already covered) with these characteristics:

- Length: 8-12 pages
- Word count: 3,000-5,000 words
- Tables: 1-3 summary tables, not comprehensive ones
- Figures: 8-12 charts
- Font: Times New Roman throughout

The font is a default with a stated exception: it applies unless the user specifies otherwise. If the editor's house style uses another typeface, the person requesting the report can name it.